**Q: We're on Claude Enterprise and I keep hearing we can stop managing users by hand. What exactly gets copied over from our identity provider?**

The feature is SCIM provisioning, which is available on the Claude Enterprise plan. It keeps your organization's membership and groups in sync with your identity provider (IdP), and the connection runs through the WorkOS integration.

Two things sync from the IdP. The first is the members in your SCIM directory. The second is SCIM groups, specifically the ones you have pushed from your IdP to WorkOS. Those groups matter because group membership determines which capabilities members with custom roles can access, along with group spend limits.